Section 11, References, of FDA-Clinical-Protocol-Template.md in Anthropic's anthropics/healthcare repository asks for a list of relevant literature and citations for all publications referenced in the protocol's text. Citations should use a consistent, standard, modern format, which might depend on what the anticipated journal requires (for example, N Engl J Med or JAMA). The preferred format is that of the International Committee of Medical Journal Editors (ICMJE).